Pine Labs Payments Assistant, the plugin that connects Claude to a Pine Labs merchant account, handles recurring payments by letting the user review three kinds of record: subscription plans, subscriptions and subscription presentations. The review can be narrowed with filters for status, frequency, amount and date. Its subscription tools are read-only, so they retrieve and explain the data.